**`McpServer`, `serveStdio` and `z` imports in a TypeScript MCP server**

`McpServer`, `serveStdio` and `z` are the three names imported at the top of `src/index.ts` in the TypeScript Model Context Protocol (MCP) weather server quickstart, which needs TypeScript MCP SDK 2.0.0 or higher. `McpServer` comes from the root of `@modelcontextprotocol/server`, `serveStdio` comes from that package's `/stdio` subpath, and `z` is a namespace import of `zod/v4`.

```typescript
import { McpServer } from "@modelcontextprotocol/server";
import { serveStdio } from "@modelcontextprotocol/server/stdio";
import * as z from "zod/v4";
```